**Q: Which IAM action do I need to add a credential to an existing vault on Claude Platform on AWS? I guessed `CreateVault`.**

It's `UpdateVault`. Every write to an individual credential maps to that action:

```text
POST   /v1/vaults/{id}/credentials
POST   /v1/vaults/{id}/credentials/{id}
POST   /v1/vaults/{id}/credentials/{id}/archive
DELETE /v1/vaults/{id}/credentials/{id}
```

Those routes create, update, archive, and delete a credential, respectively. `CreateVault` authorizes only `POST /v1/vaults`.

The same mapping matters for deny policies. Denying `aws-external-anthropic:Create*`, `Delete*`, or `Archive*` still lets a principal create, delete, and archive credentials. Shutting off all writes under `/v1/vaults` takes a deny on four actions: `CreateVault`, `UpdateVault`, `ArchiveVault`, and `DeleteVault`.